**OpenShell local log files**

An NVIDIA OpenShell sandbox has two read-only local logs that help when debugging policy behavior, according to the OpenShell v0.1.2 policy advisor guide:

- `/var/log/openshell.YYYY-MM-DD.log` is the shorthand log of sandbox activity. The local policy API's `/v1/denials` endpoint reads from it.
- `/var/log/openshell-ocsf.YYYY-MM-DD.log` holds full OCSF JSON events and is useful for SIEM ingestion. It is written only when the `ocsf_json_enabled` setting is on, and `/v1/denials` does not use it.